**Q: I often want a few different takes on the same request, but which takes are useful changes every time. Right now I either re-prompt Claude by hand or fire off the same fixed set of variations. Is there a better approach?**

Both methods you describe are the traditional ones, and each has a drawback. Manual prompting means asking several times yourself, and hardcoded parallelization produces the same variations whatever the context. The orchestrator-workers pattern, from the Claude Cookbook recipe of December 19, 2024, targets exactly this situation: you need multiple perspectives on a task but cannot predict in advance which will be most valuable. An orchestrator LLM examines the task, determines which variations matter for that specific case, and hands each one to a worker LLM that generates it.